StubHub launched its first Claude use case within six weeks, according to Anthropic's case study of the ticket marketplace. Timothy Addison, Engineering Org Chief of Staff at StubHub, described what followed: "It evolved into a continuous improvement loop—constantly refining, expanding, and optimizing the experience." He added, "The Anthropic team's support, expertise, and responsiveness helped us move quickly and confidently."